Four platforms offer agent sessions, and on all four the offering is a beta: Claude Models on Google Cloud (Anthropic managed), Claude Platform on AWS, Amazon Bedrock and the Claude API. A team on Amazon Bedrock should not expect the usual session examples to run unmodified, because most need changes and certain portions of the general session instructions are not applicable there. The feature is Claude Managed Agents, and the beta header that identifies it is `managed-agents-2026-04-01`.